**Is a 429 from the Claude OAuth revocation endpoint safe to retry? What about the other bare status codes?**

Yes, retry it with backoff. At the Claude Platform OAuth (beta) revocation endpoint, `429` means too many failed requests came from your IP address. The other status-only refusals are:

- `400`: a parameter is longer than its limit. Correct the request and don't retry.
- `500`: `auth.claude.com` failed to process the request. Retry with backoff, and contact support or your account team if it keeps happening.
- `501`: Anthropic has turned the endpoint off. Don't retry, and contact support or your account team.
- `503`: the request didn't finish. Retry with backoff.

These bodies might not be JSON. When they are, `error` is an object, not a string.